Before proposing a policy change in an NVIDIA OpenShell sandbox, an agent is told to consult two places:

- the guide file `/etc/openshell/skills/policy_advisor.md`, which it reads
- the URL `http://policy.local/v1/policy/current`, where it inspects the current policy

These are the opening steps after a `policy_denied` failure on a request that the user's task still needs. The order is laid down by the `openshell-policy-advisor` skill.